Why write several sentences about a persona when a name would fit on one line? The aim is for Claude both to emulate the character's traits and to generalize them, and fuller information helps with each. What to supply is a detailed character description: the persona's personality, its background, and whatever specific traits or quirks set it apart. In a role-based application, that description is part of setting the role with a system prompt.